A business school student gets her company valuation back with a comment from the professor: she relied on one method and never checked her figure against the market. She wants to know what a sounder approach includes.

The `creating-financial-models` skill in Anthropic's claude-cookbooks repository, a custom skill for Claude, lists five valuation principles among its best practices. It says to use multiple valuation methods for triangulation, which means arriving at a value from more than one method. It says to apply appropriate risk adjustments, to consider market comparables, and to validate against trading multiples. The last principle is to document key assumptions clearly.

The professor's first objection corresponds to the principle of multiple methods. The second corresponds to two others, considering market comparables and validating against trading multiples.